**Headless mode in Claude Code**

Headless mode is the older name for what Claude Code now calls non-interactive mode. Only the term changed. The flag is still `-p`, and the behavior is the same as it was under the old name. Older docs, blog posts and community content may still say "headless mode", and those references describe the same `-p` feature.